**Directing an agent to an MCP skill without discovery**

A server can steer an agent toward a particular Agent Skill even when the host does nothing to discover skills. All it takes is getting the skill's URI, for example `skill://pdf-processing/SKILL.md`, into the model's context, where it is readable through `resources/read`. SEP-2640, the Model Context Protocol's Final Skills Extension created 2026-04-23, permits servers to do this optionally by writing the URIs into their `instructions` field.